# Five wrong assumptions about Claude Managed Agents

Claude Managed Agents is a hosted agent service: Anthropic runs the agent loop, the developer supplies an agent config and an environment (the sandbox), and each run is a session. These beliefs lead to broken setups.

**"Mounting the repo lets the agent open a pull request."** A `github_repository` mount gives filesystem access and nothing more. The agent can edit files there and push a branch with `bash`, but the PR itself is opened through the `create_pull_request` tool of the GitHub MCP server, which has to be part of the config too.

**"Every agent needs its own environment."** Environments are shared across agents. Look for an existing one that suits the new agent before creating another.

**"Setting `web_search` to `enabled: true` is enough to get results."** That isn't so when the environment's networking is `limited`. The sites that `web_search` or `web_fetch` must reach have to appear in the environment's `allowed_hosts`. With no hosts in that list, the tools come back with no page and no search result.

**"A stored credential can be looked up in the vault later."** A vault holds the credentials that a session uses, and those credentials are write-only. They can be put in but not read back out.

**"Sending a message and an outcome together covers both cases."** A session is kicked off with one event, either `user.define_outcome` or `user.message`, and never with both. When the job is a single deliverable, such as a report or a dataset, the default is `user.define_outcome` with a rubric, which is a set of explicit criteria that can each be graded. The harness then iterates and grades the work until the rubric passes.